An API with dozens to hundreds of endpoints poses a problem for an MCP server: according to Anthropic's `build-mcp-server` skill, one tool for each operation would flood the context window and degrade model performance. The skill's answer is to keep the whole catalog inside the server and publish just two tools. `search_actions` accepts a natural-language intent and returns the matching actions along with their IDs, descriptions and parameter schemas. `execute_action` then runs a chosen action, given its ID and a params object. In the skill's Phase 3 this design is Pattern B, search + execute.